**What's inside a Claude Cowork plugin?**

A plugin for Claude Cowork bundles your tools, knowledge and workflows into a single install, so that, in Anthropic's words, "Claude shows up as a specialist from day one." Anthropic lists three kinds of component. Skills carry domain knowledge and best practices. Tools are connections that let Claude work with the tools you already use. Sub-agents are specialized agents that handle specific tasks end-to-end. Because all of these arrive together in one install, the plugin is the unit you add when you want Cowork set up for a particular kind of work.